**When and where to report a Claude Code workflow error**

Correct syntax and a complete set of required parameters are the two things to verify in a GitHub Actions workflow before reporting a validation problem with Claude Code. Should both check out while the failure continues, open an issue at github.com/anthropics/claude-code-action and provide the workflow configuration with it. This procedure applies to the error message "Workflow validation failed", which typically shows up with reusable workflows.